# How to roll out custom roles in a Claude Enterprise organization

Custom roles control which Claude features members of an Enterprise plan organization can use, and they are designed to work together with groups. Before starting, confirm that you are allowed to manage them. You must be an Owner, a Primary Owner, or a member whose custom role has the Identity & Access permission set to "Can manage."

1. **Create the roles.** Go to Organization settings > Roles and build a custom role for each set of permissions you need.
2. **Assign the roles to groups.** In the typical workflow, a member's access comes from the custom roles attached to the groups that member belongs to.
3. **Set members' roles to "Custom."** After this step, the custom roles on their groups govern their access entirely.

Skipping the third step leaves the rollout without effect. Anyone who still has the User, Admin, or Owner role gets permissions straight from that role and ignores custom roles, even when their group has a custom role assigned.

**If you use SCIM directory sync with group mappings.** SCIM directory sync works with the groups in your identity provider (IdP), and with group mappings enabled, the sync owns each member's role. Suppose you set a member to "Custom" before group mappings were turned on. At the next full sync, that member goes back to their mapped role, unless they belong to an IdP group that is mapped to "Custom." In such an organization, make sure the members who should be governed by custom roles sit in an IdP group with that mapping.